Claude logs in to `ghcr.io` with a token that it sets itself while helping a weather-app team with container images. Once an admin put that host on the approved list, the authenticated calls stopped working.

An allow entry in a Claude Tag Bundle (API in beta, Claude Enterprise organizations only) changes how traffic to its hosts is handled. Agent Proxy, which enforces domain entries, decrypts those requests. For some Anthropic and GitHub hosts, `ghcr.io` among them, it also strips an `Authorization` header that Claude sets itself, which matches this symptom. Decryption has a second cost: client certificates and certificate pinning break, so tools relying on either can fail.

Before adding an allow entry, check whether the tools that use the host depend on any of these. `DELETE /domains/{domain_id}` removes an entry, unless it is read-only.